**OpenShell lets children of a listed binary use its network rule. I assume that doesn't break the policy proofs in the claude-quickstarts openshell-policy project?**

Your assumption matches what the project's ISSUES.md states. A containment proof shows that a sandbox's policy allows nothing beyond its ceiling, the signed boundary policy that sets the most network access a kind of agent may hold. The project says these proofs are unaffected by NVIDIA OpenShell extending binary rules to child processes, because both policies in a proof are read the same way. What the behavior does change is how a rule should be written: a shell or interpreter named in `binaries` brings along everything that it starts, and the author of the rule has to account for that.